**Q: I enabled the Compliance API in Claude Console to try it out. Can I switch it off for a while and catch up on the missed events afterward?**

You may be able to switch it off, but you can't catch up. In a standalone Claude Console organization (one with no parent organization) that doesn't have Enterprise Frontier Safeguards, an organization admin can turn off the **Compliance API** toggle. The cost is a permanent gap: activity that goes unrecorded while the Compliance API is off can't be recovered later. If you disable it on Monday and enable it again on Friday, whatever wasn't recorded between those two moments stays missing from your record of organization activity.